**Code execution tool: file processing libraries**

The code execution tool in the Claude API ships a group of file processing libraries in its sandboxed Python environment. The pre-installed set is pyarrow, openpyxl, xlsxwriter, xlrd, pillow, python-pptx, python-docx, pypdf, pdfplumber, pypdfium2, pdf2image, pdfkit, tabula-py, reportlab[pycairo] and Img2pdf. Because the container has no internet access and Claude can't add packages at runtime, this list matters when planning work on uploaded or generated files.